Arjun, a freelance developer, keeps getting bug reports about problems he fixed weeks ago, because clients are still running an old copy of his Claude Code plugin. He wants the slash command itself to tell them that something newer exists.

The marketplace-considerations reference in the plugin-dev plugin's command-development skill shows an update-notification pattern. The command compares its current version with the latest version, if that is available. When the two differ, it prints both versions, what's new, the update command `/plugin update plugin-name` and a release notes link. The command then continues with its work.

```markdown
Current version: 2.1.0
Latest version: [check if available]

if [ "$CURRENT_VERSION" != "$LATEST_VERSION" ]; then
  📢 UPDATE AVAILABLE

  New version: $LATEST_VERSION
  Current: $CURRENT_VERSION

  What's new:
  - Feature improvements
  - Bug fixes
  - Performance enhancements

  Update with:
    /plugin update plugin-name

  Release notes: https://releases.example.com/v$LATEST_VERSION
fi

[Command continues...]
```

Arjun would substitute his own plugin name and release notes address.